**Midway through swapping the connect token on my Docker Compose MCP tunnel (Claude Enterprise), the second tunnel client didn't come up properly. Is the tunnel down now?**

The old tunnel client keeps serving, so the failed second client hasn't taken the tunnel down. On Docker Compose, the switch starts a second client beside the old one and removes the old one only after the new one has authenticated.

There is a risk to handle, though. A tunnel client reads the connect token at startup, and the first step of the switch already replaced `data/connect-token` with the new token. If the old client restarts, it reads that stored token. Remove the failed second client, and if you can't fix the cause immediately, store the old token in `data/connect-token` again.